**Q: Statement Auditor is just one audit tool with nothing else bundled in, right?**

No. The Statement Auditor plugin in the Claude marketplace lists four items under "What's included":

- `audit-xls` audits a spreadsheet for formula accuracy, errors and common mistakes.
- `nav-tieout` ties an LP statement to the fund's NAV pack.
- `xlsx-author` writes a .xlsx file to disk without driving a live Excel workbook.
- `statement-auditor` audits a batch of pre-generated LP capital-account statements against the fund NAV pack before distribution.

The last item has the same name as the plugin, which makes the mix-up easy. It is one of four parts, and the other three cover spreadsheet auditing, the tie-out of an LP statement and file creation.